Message IDs of the form `msg_...` belong in the logs of a platform that offers Enterprise Frontier Safeguards (EFS) on Claude Platform. For each Claude API response that has such an ID, the platform records it next to the user profile ID of the customer the request was made for. The resulting log can help the platform trace Safety Cases and Access Transparency records to a customer.